In the partner-built Zoom plugin for Claude, the zoom-video-sdk-react-native skill is marked `user-invocable: false` in its frontmatter, the metadata block at the top of its SKILL.md file. The same block lists six trigger phrases:

```yaml
user-invocable: false
triggers:
  - react native video sdk
  - zoom react native video sdk
  - "@zoom/react-native-videosdk"
  - custom video react native
  - react native session join
  - zoom videosdk react native
```

One of the six is the package name itself.